To catch mistakes, a developer at an education publisher added "now review your own work" to the end of her agent's prompt. She distrusts the result, since the reviewer is the same conversation that made every shortcut in the first place.

Outcomes in Claude Managed Agents (beta) separates the two roles. The grader, a second agent running in its own context window, cannot see the writer agent's reasoning and has no idea what shortcuts were taken. It judges the artifact against a rubric, the written definition of "done" that she supplies.

The loop works in turns. After each writer turn, the grader rereads the artifact against the rubric. It either passes the artifact or returns a per-criterion list of gaps. On a failure the writer revises and the grader checks again. This continues up to a cap that she sets.